The flexible `to_json` tool approach, taught in the Claude Academy course "Claude with Amazon Bedrock," uses one tool that accepts any object structure while the prompt describes the data to extract. Its main benefit is that it ends the constant writing and managing of large JSON schemas. Output quality falls a little short of what a dedicated schema delivers, yet the JSON from Claude is still of high quality and takes much less setup work to obtain.